`json_retries = 0` appears both before a Python manual streaming tool loop starts and after every successful `get_final_message()` call. The second reset means that only consecutive parse failures of one Claude API turn count toward the cap.

```python
try:
    with client.messages.stream(model="claude-opus-5-6", max_tokens=64000,
                                tools=tools, messages=messages) as stream:
        for event in stream:
            pass
        response = stream.get_final_message()
    json_retries = 0
except ValueError:
    json_retries += 1
    if json_retries > 2:
        raise
    continue
```

The handler covers streamed tool JSON that the SDK could not parse. API errors are not `ValueError`, so they propagate without being caught here.